**I block `../` in memory tool paths. Is that the only pattern to look for?**

No. A handler for Claude's memory tool, the code in your application that runs Claude's file requests under `/memories`, should consider rejecting several kinds of traversal sequence. These are the path fragments that step up out of a directory:

- `../`, the forward-slash form you already block
- `..\\`, the backslash form
- any other traversal pattern

Watch for URL-encoded versions as well. The sequence `%2e%2e%2f` is `../` in encoded form, and a literal search for `../` won't match it.

Pattern rejection is one safeguard among several. Also validate that paths start with `/memories`, and confirm that the canonical, resolved path stays within the memory directory.